Lucía is the operations lead at a research consultancy whose staff are spread over several countries. A colleague asks which region's tax treatment applies to the company's Claude Console organization. Lucía guesses that editing the tax number on file is how to control it.

The deciding detail is the billing address. For a Claude Console organization, the billing address determines the tax jurisdiction, meaning the region whose tax rules apply. To answer her colleague, Lucía should look at which billing address the organization has on record. The Claude Help Center article "Understanding your billing address and tax calculation" explains how to view or update it. The tax or VAT ID is edited on the Organization page at platform.claude.com/settings/organization, where she can enter or modify it and click "Save changes".